**Q: Where can I see whether my MCP servers came up in an Agent SDK run, and what states are possible?**

Look at the init message. At the start of each Claude Agent SDK query, Claude Code emits a `system` message with subtype `init`, and it includes the connection status of every MCP (Model Context Protocol) server. The `status` field has five possible values: `"pending"`, `"connected"`, `"failed"`, `"needs-auth"` and `"disabled"`. In TypeScript, you can print the list from inside your message loop:

```typescript
if (message.type === "system" && message.subtype === "init") {
  console.log("MCP servers:", message.mcp_servers);
}
```

In Python, the list is `message.data.get("mcp_servers")` on a `SystemMessage`. Treat `"failed"` and `"needs-auth"` as unusable, but don't count `"pending"` as a failure on its own.